Diego's internal Claude agent has a few hundred tools, so he wrote a filter that keeps any tool whose description shares a word with the request. It misses constantly: a request about money growing over ten years never surfaces the interest calculator, because the wording differs. Semantic tool search, shown in the Claude Cookbook's Python recipe "Tool search with embeddings", fits this problem because it compares the meaning of text instead of matching keywords.

That comparison has a prerequisite. Each tool definition must first become an embedding vector, a list of numbers that captures its semantic meaning. The recipe writes each tool out as readable text and encodes it with SentenceTransformer's `all-MiniLM-L6-v2` model. Diego would replace his word filter with those vectors, then give Claude one `tool_search` tool that returns relevant tool definitions on demand rather than front-loading hundreds of them.